**No skills, extensions, or plugins after migrating to Claude Enterprise**

In one kind of Claude Enterprise organization, five categories never come across from Claude Desktop on a cloud provider: plugin marketplaces, plugins, extensions, local MCP servers, and skills. **Settings > Privacy > Import** likewise offers users neither their instructions nor **Notes from Cowork**. Timing matters for the status that causes this, because an organization that needs HIPAA should have it in place ahead of users' first sign-in. That status is being HIPAA-ready.